The Status column records the verdict on each lever in the options table of a measured latency-optimization search, the staged comparison of many speed-up changes to a Claude API workload on an eval. It accepts four values and no others: kept, dropped, can't tell and not tried. Each lever, meaning each candidate change that the search looked at, carries exactly one of them. The value "not tried" is never written alone, because it comes with the reason the lever was skipped.